**How to Start the Sketch MCP Server for Use with Claude**

Claude works with Sketch designs through Sketch's MCP server, the connection point that the Sketch listing on the Claude marketplace (claude.com/marketplace/plugins/sketch) links Claude to. The listing page has an "Add to Claude" link, and it describes the connection as a way to explore designs, organize documents, generate code and export assets.

The server comes built in to the Sketch Mac app, so it is started from inside Sketch itself. The listing gives three steps:

1. Make sure that Sketch is running.
2. Open a document.
3. Press **S** to open the command bar, type "MCP", and select "Start MCP Server".

The third step holds three actions in sequence. The **S** key brings up Sketch's command bar, "MCP" is the text to type into it, and "Start MCP Server" is the command to select.

Opening a document comes before starting the server in these instructions. The server runs locally on the user's device, and it works with any open document.

Once the server is running, a user can turn to the tasks that the listing describes. Among them, according to the listing, are organizing and exporting assets with Claude and generating screens and components as code.